**`withOptions` and endpoint-specific base URLs in the Anthropic TypeScript SDK**

`withOptions` is a helper on the client of the Anthropic TypeScript SDK (`anthropic-sdk-typescript`). It was added in version 0.50.0, released on 2025-05-09. A second client feature, support for endpoint-specific base URLs, came in version 0.55.0, released on 2025-06-24, where it was the one listed feature.